A product designer has drawn thumbs-up and thumbs-down icons beside each AI reply in a recruiting firm's meeting app. Kofi, the C++ developer, has to connect them to something real.

The Zoom Meeting SDK for Windows accepts a user's quality feedback on answers from AI Query, the AI Companion feature that responds to questions about meeting content. Each answer is delivered to `onReceiveQueryAnswer` as an `IMeetingAICompanionQueryItem`, and that same item has a `Feedback()` method. Kofi maps one icon to `MeetingAICompanionQueryFeedbackType_Good` and the other to `MeetingAICompanionQueryFeedbackType_Bad`.

```cpp
pQueryItem->Feedback(MeetingAICompanionQueryFeedbackType_Good);
// or
pQueryItem->Feedback(MeetingAICompanionQueryFeedbackType_Bad);
```

The AI Companion example in the partner-built Zoom plugin places these calls, commented out, in the branch for successful answers, to be sent if the user indicates quality.